The finance administrator at a design agency, Rashid, sees charges for a model that the developers say they never selected as their main one. Some staff use API billing and others are on subscription plans.

The likely cause is the advisor tool in Claude Code, a deprecated feature that lets the main model consult a second, typically stronger model. The advisor reads the conversation on each call, which consumes tokens at the advisor model's rates on top of the main model's usage. Billing depends on the account type:

- **API billing**: advisor tokens are charged at the advisor model's input and output rates.
- **Subscription plans**: advisor usage counts toward the plan's usage limits. The exception is a Fable advisor, which bills to usage credits on plans where Fable usage does.

A Sonnet main model with an Opus advisor on API billing therefore incurs Opus-rate tokens for every consultation.